# Glossary: advisor tool terms for multi-request conversations

These terms apply to the advisor tool in the Claude Messages API (beta, type `advisor_20260301`), which lets an executor model consult an advisor model mid-generation.

**Round-tripping.** Sending the complete assistant content, `advisor_tool_result` blocks included, back in later requests without alteration. The procedure does not vary by advisor model.

**Redacted result.** The `advisor_redacted_result` variant, which holds encrypted advice. The newest Opus model, `claude-opus-5-6`, returns it as advisor. On the following request the server decrypts the block and renders the advice into the executor's prompt.

**Pending call.** An advisor `server_tool_use` block with no result yet. The stop reason determines the follow-up. For `"pause_turn"`, append the assistant message as it is and repeat the request with the same advisor tool and beta header. For `"tool_use"`, which occurs when the executor also called a client tool in that turn, send your `tool_result` blocks, and the advisor call runs at the beginning of that request.

**Dropping the tool.** Omitting the advisor from `tools` while old result blocks remain in `messages`. The API accepts this and preserves the blocks, though the model cannot reach the advisor in that request. It requires that no call is pending and that the `advisor-tool-2026-03-01` header is still present. That header covers advisor result blocks only, so histories with thinking blocks are an exception.

**Edit to `tools`.** Removing the advisor tool, or altering its `model`, `max_uses`, `max_tokens` or `caching`. The consequence is that existing thinking blocks become invalid.

**Prefix check.** A check that an executor model may run. If the executor runs it, a request made after an edit to `tools` with thinking blocks in the history can get a 400 error.